An engineer at a grocery-delivery startup receives a one-line request: "Let shoppers reorder past baskets." She cannot tell what should happen when an item is out of stock, how anyone will check the work, or whether the inventory team has to change something first.

The write-spec skill in Anthropic's product-management plugin addresses gaps like these when Claude drafts a product requirements document (PRD). For each requirement, it tells Claude to do four things. Claude writes a clear, unambiguous description of the expected behavior. It includes acceptance criteria, written in Given/When/Then format or as a checklist. It notes any technical considerations or constraints. It also flags dependencies on other teams or systems.

For the reorder request, a requirement written this way would state the out-of-stock behavior, list the criteria that confirm it, and name the inventory team as a dependency.